"Forty unread" tells Kenji, an executive assistant who codes a little, almost nothing. He wants to know how many are pressing and how many are bulk mail. The `daily_summary` example listener, a TypeScript script in the email-agent demo of Anthropic's claude-agent-sdk-demos repository, splits the unread list with plain string filters. An email is urgent when its lowercased subject contains "urgent" or "asap", or its sender contains "boss@company.com". It is a newsletter when the sender contains "newsletter" or "noreply", or the subject contains "unsubscribe". A third filter collects emails with `hasAttachments`. Regular mail has no filter of its own: it is the unread total minus urgent minus newsletters. In the code, `unread` is the array of fetched unread emails.

```typescript
const urgent = unread.filter(e =>
  e.subject.toLowerCase().includes("urgent") ||
  e.subject.toLowerCase().includes("asap") ||
  e.from.includes("boss@company.com")
);
const newsletters = unread.filter(e =>
  e.from.includes("newsletter") ||
  e.from.includes("noreply") ||
  e.subject.includes("unsubscribe")
);
const hasAttachments = unread.filter(e => e.hasAttachments);
const other = unread.length - urgent.length - newsletters.length;
```